Treating a corrupt token file as if it were empty would allow any Linear workspace to install the Linear × Claude Managed Agents bridge. For that reason the bridge stops at startup rather than run on the damaged file. A developer recovers either by repairing the file's JSON or by removing the file and installing again through `/oauth/authorize`. The message that signals this condition names the token file itself: `FATAL: … .linear-tokens.json is not valid`.